Stepping up from `high` on Claude Sonnet 4.6 leads straight to the top token-spending level, with nothing in between. Claude Opus 4.6 and Claude Mythos Preview are the same: all three support `max` for Claude Platform's effort parameter and lack `xhigh`. Having both upper levels requires a Claude 4.7 or later model. Apart from those later models and the three named here, no Claude model offers `max` effort.